**I thought every MCP vulnerability had to be escalated to the Linux Foundation because of the Cyber Resilience Act. A bug came in that nobody seems to be exploiting. Does it go up the chain?**

No. In the Model Context Protocol (MCP) project, a vulnerability with no evidence of exploitation is not an escalation event under the EU Cyber Resilience Act (CRA). Escalation to the Linux Foundation CRA steward is for actively exploited vulnerabilities and for severe incidents, such as a compromise of the release process. An unexploited bug still belongs in a private advisory on the affected repository, and the maintainers who receive the report coordinate the fix and the advisory across every affected SDK.